Analytics chat, the Enterprise plan feature in which Claude answers questions about organization usage, lets you export the charts that it returns. Hover over a chart and click to download it. The exported file can then be shared with stakeholders who don't have access to the analytics dashboard.